A `read_only` memory store in a Claude Managed Agents self-hosted sandbox needs an extra step if the agent must not alter even its local view. The setting guards the Anthropic-hosted store against upload, while `bash` remains able to modify the working copy under `/mnt/memory/`. Two fixes are available to the operator: disable `bash`, or mount the path read-only.